**Claude Code's Chrome integration and Google Docs**

Claude Code's Chrome integration, which drives your browser through the Claude in Chrome extension, can write straight into a Google Doc with no API setup. You give it a prompt that includes the document URL:

```text
Draft a project update based on the recent commits and add it to my
Google Doc at docs.google.com/document/d/abc123
```

Claude opens that document, clicks into the editor, and types the text. The integration requires extension version 1.0.36 or later, sign-in with `/login`, and a direct Anthropic plan: Pro, Max, Ultra, Team, or Enterprise.